Caching a prompt for Claude Mythos 5.2 on Amazon Bedrock means setting the cache breakpoints explicitly, and the same goes for Claude Fable 5.2. The reason is the endpoint. Both models are reachable on Bedrock only through `bedrock-runtime`, and that endpoint is an exception to Bedrock's otherwise GA support for automatic prompt caching. It answers with a 400 error when a request carries top-level `cache_control`.